A pK–12 educator who wants to teach fellow teachers how to work with AI needs preparation as a facilitator, not only as a learner. Claude Academy offers that preparation in the course AI Fluency for pK-12 Train the Trainer. After taking it, the educator can lead AI fluency training for colleagues and steer this transition within a school or district on terms that educators set themselves.